Account balance, statements, bill slips, investments and piggy banks each get a single tool name on one Claude marketplace listing. In that order, the names are `balance_account_get`, `statements_list`, `bills_slips_list`, `investments_list` and `piggy_list`. They appear alongside separate sets of tools for cards, Pix and Open Finance, and the listing that shows them all is the one for the PicPay plugin.